One million tokens is the context window that Claude 4.6 and later models provide on Amazon Bedrock (`bedrock-runtime`). An input of 500k tokens, for example, is within that window. The same input exceeds the 200k-token window of four earlier models on this endpoint, namely Claude Haiku 4.5, Claude Sonnet 4.5, Claude Opus 4.1, and Claude Opus 4.5. Bedrock's separate 20 MB payload limit can be reached before the token limit.